**`definition`: three accepted tool kinds and two exclusions**

`definition` holds the tool inside a `tool_definition` object, which the Claude Messages API accepts in `tool_addition` blocks under the `inline-tools-2026-09-15` beta header. Its shape matches a `tools` array entry. Custom tools, Anthropic-defined client tools and Anthropic-defined server tools all qualify, and usual settings such as `cache_control` and `defer_loading` carry over, although a deferred definition can't have `cache_control`. During the beta, computer use and browser use are rejected with a 400 error stating the restriction. Declare those two in `tools` and add them by reference.